"No analytics here" is what a Claude Code plugin should conclude from either of two situations: the analytics noun is missing from `$` altogether, or the engine supplies its own version of the noun and calls to it put nothing in the queue. Each arises when a plugin calls `$.telemetry` in a place where the `telemetry` mod, the plugin shipped with the CLI that queues analytics rows, is not present.